# Pairing Session: Reading a First Streaming Loop for Claude Managed Agents in Python

*Two developers look over a loop that handles custom tools, meaning tools that the client executes.*

**Noor:** I send the `user.message`, then I start listening.

**Teo:** Swap those. Open the stream, and send the message that starts the turn while the stream is live. `.stream(...)` is a context manager on `client.beta.sessions.events`, next to `.send(...)` for posting your events and `.list(...)` for polling.

```python
with client.beta.sessions.events.stream(session.id) as stream:
    client.beta.sessions.events.send(
        session_id=session.id,
        events=[{"type": "user.message",
                 "content": [{"type": "text", "text": "Run the tests."}]}],
    )
    for event in stream:
        match event.type:
            case "agent.custom_tool_use":
                ...  # branch on event.evaluated_permission
            case "session.status_idle" if event.stop_reason.type != "requires_action":
                break
```

**Noor:** Why the guard on the last case? Idle sounds finished.

**Teo:** An idle event whose stop reason is `"requires_action"` says the session is waiting on us. We keep reading, and leave only when an idle event has some other stop reason.

**Noor:** Does this shape approve every kind of tool?

**Teo:** Only `agent.custom_tool_use` is matched. Built-in and MCP calls show up as `agent.tool_use` and `agent.mcp_tool_use`, so they need their own branch for `evaluated_permission == "ask"`.

**Noor:** And if the network drops?

**Teo:** This basic loop has no handling for dropped streams or restarts. A tool error or a failed send stops it. It also still runs a tool when an interrupt closed the call before the tool started, for instance while someone was approving it.